The canonical mappings table in the run1-toml Translation Rulebook (anthropics/code-migration-kit-with-claude-code) fixes how constructs in Python's toml 0.10.2 become TypeScript. A `dict` becomes `Record<string, TomlValue>` as a plain object. Because JS preserves insertion order, the `OrderedDict` variant in `ordered.py` is a no-op shim, still ported 1:1 with a comment. `None` in data becomes `null`, never `undefined`. An optional parameter `=None` becomes `param?: T`. Both `int` and `float` become `number`, and TOML ints beyond `Number.MAX_SAFE_INTEGER` get a `TODO(port)` marker. Chains of `isinstance(x, T)` become `typeof` or `instanceof` narrowing in the same order.